**I'm new to the Claude API. Claude's response has a thinking block and then a tool call. When I send my tool's output back, can I drop the thinking part and keep only the call?**

Keep it. During tool use with thinking, the Claude API requires the `thinking` blocks of the last assistant message to be passed back. The way to preserve them is to return the response's whole `content` array, unchanged, as an assistant message, followed by a user message with the tool result. In Python, the end of your `messages` list looks like this, where `tool_results` is your list of `tool_result` blocks:

```python
{"role": "assistant", "content": response.content},
{"role": "user", "content": tool_results},
```

This applies to blocks that look blank, too. With `display: "omitted"`, the default on Claude 4.7 and later models, a block's `thinking` field is empty, and you still pass that block back.